Anthropic Interviewer, the research survey tool on consumer products such as Claude Free, Pro, and Max, can interact with Claude's Memory feature. For sessions completed on or after September 29, 2026, a participant who has enabled Memory may have their interview responses added to their Memory or used to personalize future conversations with Claude. Either use is consistent with the choices the participant makes during the session.